**What happens at the compaction trigger**

The compaction trigger in the Claude API is the input-token threshold at which the `compact_20260112` context edit fires, with a minimum of 50K tokens. Once the agent's context crosses it, the older conversation is replaced by a model-generated summary and the context size falls sharply. The agent then carries on with the same task in a lean window. The feature requires the `compact-2026-01-12` beta. These Python values set a 180,000-token trigger:

```python
betas = ["compact-2026-01-12"]
context_management = {
    "edits": [
        {
            "type": "compact_20260112",
            "trigger": {"type": "input_tokens", "value": 180_000},
        }
    ]
}
```